**Plugin root directory (Claude Agent SDK)**

The plugin root directory is the folder that a Claude Agent SDK plugin path should point to. It is the parent of `skills/`, `agents/`, `hooks/`, `commands/`, or `.claude-plugin/`. If a Claude Code plugin keeps its skills in `./my-plugin/skills/`, the root is `./my-plugin`, and the TypeScript entry in the `plugins` option reads:

```typescript
{ type: "local", path: "./my-plugin" }
```